**Q: I only need to fetch one Zoom contact group, nothing gets modified. `contact_group:read:admin` covers that, right?**

Not according to the listing. The Zoom plugin's classic OAuth scopes reference, in the anthropics/knowledge-work-plugins repository, places the "Get a contact group" API under the write scope, `contact_group:write:admin`, and not under the read scope.

Both scopes belong to the IM Group category. `contact_group:read:admin` ("View all contact group information") has two APIs: "List contact groups" and "List contact group members". `contact_group:write:admin` ("Manage all contact group information") has six: creating, getting, updating and deleting a contact group, adding contact group members, and removing members from a contact group.